Printing each event to a write-once archive is how a developer at a sports recap service tries to guard her records of Anthropic staff views. The archive protects her copies, yet it cannot show that what she received matches an unaltered original.

Access Transparency offers a transparency log (beta) for this purpose. It is an append-only, signed record of the organization's Access Transparency events, which arrive on the Compliance API Activity Feed. The log comes with inclusion proofs and consistency proofs, and the organization checks them on its own infrastructure, independently of Anthropic's serving systems.

She should run that verification on her own machines to confirm that events have not been altered. One boundary applies: the events committed to the log are those recorded after the organization's transparency log is created, so earlier ones fall outside this check.